**Need the full enum for Security posture control results in the Compliance API, with meanings. Thanks.**

There are four. An attestation, mentioned below, is a person's recorded statement about a control.

- `passed`: the control meets the recommended value, or a Completed or Accepted risk attestation is in effect.
- `failed`: the control does not meet the recommended value, or it is attested `control_failed`.
- `not_attested`: a manual control has no attestation in effect.
- `descriptive`: unrated, even when attested. This covers information-only controls, plus controls that do not apply or could not be read.

Two cautions apply. An accepted risk yields `passed` on an automatic or manual control that isn't in place. In the endpoint's response, an automatic control attested as Completed while its check fails is `failed`.